Claude Managed Agents workflow runs (beta), which execute agent-written programs that run many agents, support twenty models: `claude-fable-5-2`, `claude-mythos-5-2`, `claude-fable-5-1`, `claude-mythos-5-1`, `claude-fable-5`, `claude-mythos-5`, `claude-mythos-preview`, `claude-opus-5-6`, `claude-opus-5-5`, `claude-opus-5`, `claude-sonnet-5-6`, `claude-sonnet-5-5`, `claude-sonnet-5`, `claude-haiku-5-5`, `claude-haiku-4-5-20251001`, `claude-opus-4-8`, `claude-opus-4-7`, `claude-opus-4-6`, `claude-sonnet-4-6`, and `claude-opus-4-5-20251101`. Two of these IDs end in a date, the ones for Haiku 4.5 and Opus 4.5.